Tool descriptions and API parameters are among the levers that a hill-climbing analyzer may propose changing. The analyzer is the subagent that reads train transcripts and suggests the next change to a Claude-powered app being improved against a fixed eval. It is not confined to new wordings of the same prompt sentence. Trying a different lever entirely is acceptable, particularly in early rounds, because learning where the headroom lies can be worth a round.